Five space-separated values and a zone name such as `"America/Los_Angeles"` are enough to describe when an agent should start working without a person prompting it. Claude Managed Agents (beta) reads the five values as `minute hour day-of-month month day-of-week`, which is standard POSIX cron, and expects the zone name in IANA format. They go in the `expression` and `timezone` fields of a scheduled deployment's `schedule`. If you are unsure whether a cron string is valid, check it in the Claude Console, which also generates expressions.